A class balance audit, as Claude Platform's eval health checklist defines it for classification-style evals, has three parts. The auditor checks how the labels are distributed across cases. The report then shows the majority-class baseline, the score from always choosing the most frequent label, alongside the model scores. Finally, when the set contains both positives and negatives, precision, recall and specificity are preferred to accuracy on its own.